**Q: Code execution tool errors in the Claude Messages API: which codes can I see?**

A failed result inside a `code_execution_tool_result` block has content of type `code_execution_tool_result_error`, and its `error_code` is one of four strings: `invalid_tool_input`, `unavailable`, `too_many_requests` or `execution_time_exceeded`.

```json
{
  "type": "code_execution_tool_result_error",
  "error_code": "execution_time_exceeded"
}
```

The related bash and text editor result blocks share those four codes and each add a fifth. The `bash_code_execution_tool_result_error` object adds `output_file_too_large`, and `text_editor_code_execution_tool_result_error` adds `file_not_found`. Neither extra code belongs to `code_execution_tool_result_error`, so a validator for this object needs only the four values.